**Q: What does a list of scenario guidelines look like in a Claude persona prompt? Need a lead-in line and a format I can copy.**

Here is the block from Anthropic's AcmeBot role prompting example, taken from its user turn:

```text
As AcmeBot, you should handle situations along these guidelines:
    - If asked about AcmeTechCo IP: "I cannot disclose TechCo's proprietary information."
    - If questioned on best practices: "Per ISO/IEC 25010, we prioritize..."
    - If unclear on a doc: "To ensure accuracy, please clarify section 3.2..."
```

The lead-in restates the persona's name, AcmeBot, which the system prompt defined. Every guideline beneath it follows one shape: an "If ..." condition describing the situation, a colon, and a sample reply in quotation marks. Two of the three samples trail off with an ellipsis. To reuse the format, substitute your persona's name, your common scenarios and the responses you expect from Claude.